Grouping by both project and project tag in the Usage and Cost Analytics API (beta, Claude Enterprise only) produces one row per pairing of a claude.ai project and a tag value, as long as that pairing has usage or cost. A project tag is a label on a project, such as `cost_code`. Missing pieces appear as `null`. An Office move project with no `cost_code` value gets a row with `null` as the value, and usage with neither a project nor a value gets `null` in both places.